An endpoint such as `http://collector.example.com:4317` is a typical OpenTelemetry target for Claude Code on a developer's machine, but it won't receive data from a Claude Code cloud session in an Anthropic-hosted environment. Ports like 4317 and 4318 are blocked on the cloud session's network. To collect telemetry from cloud sessions, expose the collector over `https://` on port 443 and point `OTEL_EXPORTER_OTLP_ENDPOINT` at that address.